**Can refused turns be queued into a batch for another model?**

An application that collects refusals from `/v1/messages` might want to retry them on a different Claude model through a Message Batch. That plan doesn't work with the tokens those refusals can return under Resumable Messages (beta header `resumption-2026-10-08`), because a batch won't take them. Each one has to go back to `/v1/messages`. The token in question is the `available_on_other_model` token.